Where does the key come from when Python code calls the Claude API and never mentions one? It comes from the environment. The Anthropic Python SDK falls back to an environment variable whenever the client is built without an `api_key` argument, and that variable is named `ANTHROPIC_API_KEY`. With it set, this script needs no key in its text:

```python
from anthropic import Anthropic

client = Anthropic()

message = client.messages.create(
    max_tokens=1024,
    messages=[{"role": "user", "content": "Hello, Claude"}],
    model="claude-opus-5-6",
)
print(message.content)
```